**We maintain per-session sandbox images in Python, TypeScript and Go for self-hosted Claude Managed Agents. What's the graceful-shutdown wiring in each?**

`EnvironmentWorker` installs no signal handlers, so each entrypoint turns SIGINT and SIGTERM into cancellation itself. A cancelled worker still uploads changed memory files; a killed one runs no teardown.

Python cancels the task:

```python
task = asyncio.create_task(EnvironmentWorker(client, workdir="/workspace").handle_item())
loop = asyncio.get_running_loop()
for signum in (signal.SIGINT, signal.SIGTERM):
    loop.add_signal_handler(signum, task.cancel)
with contextlib.suppress(asyncio.CancelledError):
    await task
```

TypeScript passes `signal: controller.signal` in the worker's options and aborts it:

```typescript
process.once("SIGTERM", () => controller.abort());
process.once("SIGINT", () => controller.abort());
```

Go creates the context with `signal.NotifyContext(ctx, os.Interrupt, syscall.SIGTERM)` and hands the resulting context to `HandleItem`. In all three languages, allow at least 30 s before any hard kill.